# Design Note: Agent Skills in a Cloud-Hosted Agent

**Context.** This note concerns an AI agent that runs on a remote server or in a sandbox and needs to support Agent Skills, the open standard that packages instructions for a model in `SKILL.md` files.

**Discovery.** Scanning the user's filesystem for skill directories suits an agent that runs locally. A cloud-hosted or sandboxed agent has no access to the user's local filesystem, so it needs an alternative mechanism. The options include an API, a remote registry and bundled assets.

**Scopes.** The deployment model determines which scopes, or levels of installation, make sense. Project-level and user-level skills are the common pair for local agents, and other scopes are possible: organization-wide skills that an admin deploys, and skills bundled with the agent itself. When the agent works on a cloned repository, project-level skills travel with the code and can be scanned there. User-level and organization-level skills have to be provisioned from an external source.

**Catalog.** However the skills arrive, the first tier of loading stays the same. At session start the model receives the catalog, made of each skill's name and description, for about 50-100 tokens per skill. That is how it knows from the beginning what is available.

**Access to content.** The remaining choice depends on the model's capabilities. A model that can read files may open `SKILL.md` directly. Where it cannot, the agent's developer has two alternatives: offer a dedicated tool, or place the skill content into the prompt programmatically.